The head of an early-stage drug program has several candidate targets and a small team. Reading every relevant study by hand would take time she would like to spend elsewhere, and she needs to see where published findings agree or differ.

Elicit, a plugin on the Claude marketplace, is aimed at her field: its server is built for life sciences research and development (R&D) workflows. According to the listing, the server enables agents to do three things without manual literature review: rapidly survey evidence, compare findings across studies, and surface key data points.

The listing claims that this speeds up "everything from target discovery to systematic evidence assessment". Her candidate targets sit at the first end of that range, and a colleague assessing evidence systematically would fall at the other.